WAG stands for workload authorization grants, a feature of self-hosted Claude Managed Agents that falls under agent identity and is in beta. With WAG, the server you host can obtain an OAuth access token for each of its agents, and that token takes the place of one that you would supply. The purpose is to let agents call MCP servers that sit behind an authorization server.